An IT administrator at a logistics firm, Hana, was asked to hand a key to a colleague who only needs to look up details of an add-on release in the company's Claude Enterprise organization. She wanted to know which kind of key and which permission would be accepted.

The lookup runs through Get Plugin Version (`GET /v1/organizations/plugins/{plugin_id}/versions/{version}`) in the Claude API's Plugins API. It accepts two kinds of credential. One is an Admin API key carrying either the `read:plugins` scope or the `read:org_audit` scope. The other is a Compliance Access Key with the `read:compliance_org_data` scope, but that scope is accepted only while the Compliance API is enabled. If Hana chooses the Compliance Access Key, the calls depend on the Compliance API staying on.